**What tools does Claude actually get when the Bitsight MCP server is connected? I'd like the exact names.**

There are nine. The Bitsight MCP server, which connects Claude to an organization's Bitsight data and the full Bitsight API, exposes `invoke_mutate_api`, `invoke_query_api`, `list_api_groups`, `list_apis`, `read_api_schema`, `resolve_term`, `search_apis`, `search_kb`, and `submit_api_advice`. These are the names given on the Bitsight plugin's page in the Claude marketplace. You don't need to write calls yourself, since the server is meant to be used by asking Claude in plain language.